**Q: `url_sources` is null on my agent's `web_fetch` config. That means no source of URLs is being excluded by that setting, right?**

Right. In the `anthropic_beta_agent` data source of the Anthropic Terraform provider (public beta), which retrieves a Managed Agents agent, `url_sources` says which sources contribute URLs that the `web_fetch` tool may fetch. It is null when not set, and that allows every source.

The attribute is read-only, lives at `tools.agent_toolset_20260401.configs.web_fetch.url_sources`, and is always in the object form. The object has three nested attributes, `client_tool_results`, `server_tool_results` and `user_input`. Keep in mind that `allowed_domains` and `blocked_domains` are separate attributes on the same `web_fetch` config.